**Q: Adding bounds checks to my computer use handlers. Which numeric ranges matter?**

Three inputs in Claude's `computer_toolset_20260801` toolset have stated limits:

| Member | Field | Range |
| --- | --- | --- |
| `key` | `repeat` (optional) | 1 to 100, default 1 |
| `hold_key` | `duration` | seconds, up to 300 |
| `wait` | `duration` | seconds, up to 300 |

A `key` call without `repeat` is therefore a single press, while `{"text": "Tab", "repeat": 4}` presses Tab four times. `hold_key` keeps a key down for the duration. `wait` touches nothing and pauses before the next action, for example while an application is loading.